**OTLP fields on the Telemetry & updates page**

**OTLP endpoint** and the other OTLP fields on the Enterprise Admin Console's **Telemetry & updates** page take over Claude Code's OpenTelemetry export, which managed settings configure with `CLAUDE_CODE_ENABLE_TELEMETRY` and the `OTEL_` variables. One case needs an extra step. If the collector requires a token and some sessions don't use the organization's connection (the provider or gateway on the **Connection** page), the admin sets an **OTLP headers helper script** before removing those variables.